**Prompt cache writes at 1.25x, 2x for the 1-hour duration, batches at half price. Are those fixed constants on the Claude API?**

Don't treat them as fixed. Quoted multipliers such as the cache write rates and the batch discount are current as of when they were written down, and nothing more. Check each one on the Pricing page before you compute a savings ceiling, meaning the most that a given lever could cut from your bill. Where the page shows a different figure from the one you have, use the page's.

While you're there, get the cache-read rate too. That one differs by model, so you need the value for the model you actually run. A ceiling built on a stale multiplier can misrank your levers.